**Contents of the Tinysend plugin**

The Tinysend plugin for Claude, which works with tinysend newsletters, has three parts. The first is a connector, also named Tinysend, that connects to `mcp.tinysend.com`. The other two are skills, each describing a set of tasks and when to use it: `tinysend-newsletters` and `tinysend-onboarding`.